A freelance developer is about to hand a working credential to a subcontractor and worries about what happens if it ends up pasted into a chat or a public repository. She would like the credential to stop working at some point without her having to remember it.

The Claude Console answers this by letting her set an expiration date, meaning an end date for the key, at the moment she creates it. The option covers both API keys and Admin API keys, and it is a feature for API accounts. Anthropic's stated reason is that an end date limits the damage if a key leaks.

To use it, she creates the key in the Claude Console and chooses an expiration during creation. The Console's API keys table has an Expires column, where keys can show a date or no expiry.